Mixing effort levels lets a single Claude Fable 5.2 workflow use different amounts of thinking, tool calling, time, and tokens at different stages. One pattern is to plan and iterate with the model at `medium`, which suits interactive work, and then raise effort for the long, unattended part. Within one conversation, the switch can be made with per-message effort (beta, on platforms that offer it), which keeps the prompt cache.